**Letting the user keep talking while a slow tool runs**

A chat application built on async tools for the Claude Messages API gets follow-up messages while slow calls are running. The reference Python loop isn't ready for them: it has one opening user message, and it rebuilds the last message on the assumption that only tool results are in it. The fix keeps the user's text in separate storage and assembles every `user` message in one place, results first and text second. That place is the loop's `add_results` function.